**Q: I like Claude Code's auto mode, but I want to look things over before Claude pushes or opens a pull request. Do I have to switch modes?**

You can stay in auto mode. Add `permissions.ask` rules for those commands, which gives you a human checkpoint before they run. The rules match the command as written.

Without them, a push to any branch of the repository you're working in, or a pull request that matches what you asked for, runs with no prompt. The exception is a push or pull request on the blocked list of auto mode's classifier, the model that reviews actions for you. Examples are secrets or sensitive data leaving the repository, and a pull request aimed at another repository or organization.